Two colleagues disagree over which of their patches to the Anthropic Python SDK could break users. One adjusted a type annotation, so a type checker now reports something different while the program runs exactly as before. The other left every signature untouched but slightly altered what a method does when called.

The CLAUDE.md in the anthropic-sdk-python repository settles it with one principle: "Runtime behaviour is the contract." A change that only a type checker notices isn't breaking, so the annotation patch is not a breaking change. A subtle change in what the code does at runtime is breaking, even when every signature stays the same, so the second patch is. If users could depend on the old behaviour, that change waits for a deprecation cycle or the next major version.